Every night, a museum's build pipeline pipes its Claude key into the `ant` command-line tool to generate exhibit captions, and a check greps the debug output for `X-Api-Key: <REDACTED>` to confirm that a key was sent. After the move to `ant` 2.0.0, that check matches nothing.

Version 2.0.0 is the first `ant` release on Claude API version `2026-10-21`, and it sends the key as `Authorization: Bearer <key>`. That holds both for a key piped to `--api-key-stdin` and for one in `ANTHROPIC_API_KEY`. With `--debug`, the request log therefore prints this line, which is what the check should look for:

```text
Authorization: Bearer <REDACTED>
```

Check the destination as well. When `--base-url` or `ANTHROPIC_BASE_URL` sends `ant` through a proxy or gateway that reads `X-Api-Key`, change that proxy or gateway to take the key from `Authorization`.